**Q: Is there a special command or mode I have to switch on before Claude on iOS will use my calendar or reminders?**

No command is needed. When Claude in the iOS app determines that an app integration would be helpful, such as messaging, Calendar or Reminders, it suggests that integration automatically. The suggestion appears as a card or prompt inside your conversation, and you review it and take the action from there.

In practice you just write normally. "Remind me to call the dentist tomorrow at 2 PM" is enough. For features like Calendar or Reminders, Claude requests access if you haven't already granted it. These integrations are supported on all Claude plans, except that health features (beta, US only) need Pro, Max or Ultra, and Team and Enterprise members can't currently use location.